After an evening of study, a junior backend developer misses the passing score on the final quiz of a Claude Academy course. She blocks out her whole weekend, assuming she has to go through every lesson from the start.

That plan is unnecessary. In Claude Academy, a failed final quiz means retaking that one quiz. Her lesson progress is kept, and each quiz she passed earlier remains passed, so the missed quiz is all that stands between her and the completion badge, the record Academy issues once all required quizzes are passed.

She can retake it right away, and the number of retries is not capped. The single exception is the daily limit on completion badges: if she has reached it, the quiz opens again at midnight US Pacific time.